# Worked example: sizing an unrecognized gateway model in Claude Code

Priya starts Claude Code through her team's LLM gateway and sees this message:

```text
Claude Code doesn't recognize the model "my-gateway-opus", so it assumes a context window of 1m tokens.
```

She runs `/status` to confirm which model the session uses. The command shows the model and her account information. A configured status line would have shown the model too.

The warning matters because Claude Code auto-compacts a conversation to fit the window it assumes. Had the model really offered 1M tokens, she could have left things alone. The gateway team tells her the real window is 400,000 tokens.

Her first attempt is `claude update` in the shell, in case the model is newer than her Claude Code version. If the update had made the ID recognizable, no further configuration would be needed. The ID remains unrecognized, so she declares the window:

```bash
export CLAUDE_CODE_MAX_CONTEXT_TOKENS=400000
claude --model my-gateway-opus
```

Since the ID is unrecognized and contains no `[1m]`, the variable applies on its own, and proactive compaction continues at the declared window. A teammate whose unrecognized ID is `claude-sonnet-latest` needs Claude Code v2.1.324 or later for the same result. Now that Claude Code uses the supplied window, the warning no longer appears when she starts a session on that ID.

She also considered `CLAUDE_CODE_DISABLE_UNKNOWN_MODEL_WINDOW_ENFORCEMENT=1`. On an unrecognized ID, it postpones compaction until the API rejects the conversation with a too-long error that Claude Code recognizes. Her gateway rewrites errors into its own wording, and Claude Code skips that recovery when it doesn't recognize the wording, so she left the variable unset.